**Walkthrough: building a report generator with Claude Agent Skills in C#**

This walkthrough follows a console program that asks Claude to produce a file and then downloads it, using the Anthropic C# SDK. Every feature involved is non-beta, so the program calls `client.Messages.*` and imports `Anthropic.Models.Messages`.

**Attach the skill.** Agent Skills need two pieces: a `ContainerParams` whose `Skills` list holds `SkillParams` entries, written `Skills = [new SkillParams { ... }]`, and the tool type `CodeExecutionTool20260521`.

**Look up what goes inside the braces.** To find names related to `SkillParams`, search the package's assembly:

```bash
strings ~/.nuget/packages/anthropic/*/lib/*/Anthropic.dll | grep -i skill
```

This lists class and property names. It will not list snake_case wire fields like `stop_reason` or `output_tokens`, which the DLL keeps in a different form. Write the names you found into `Program.cs` and build. A bad guess returns `error CS1061: 'X' does not contain a definition for 'Y'` in seconds, which beats waiting on the slow first compile of a `dotnet run` reflection probe.

**Fetch the result.** The output comes down in two calls: `client.Files.Download(fileId)`, then `ReadAsStream()` on the response it returns.

**Associate a user profile.** Create one with `client.UserProfiles.Create(...)`, or find an existing one with `client.UserProfiles.Retrieve(id)` or `client.UserProfiles.List()`. The profile's id goes into `UserProfileID` on `MessageCreateParams`.

**Add cache diagnostics.** Set `Diagnostics = new() { PreviousMessageID = ... }`. The other types to know for this feature are `CacheControlEphemeral` and `ContentBlockParam`.